**Our team wants every GitHub pull request in our repo reviewed without anyone having to remember. Do we just tell everyone to run `/code-review`?**

That command isn't the tool for automatic coverage. `/code-review` is a local command: a person types it in their own Claude Code session, and Claude reviews their branch or a target they name. For reviewing every pull request in a repository automatically on GitHub, the feature you want is Code Review, a managed service. It has to be turned on by an Owner or a Claude Ship admin, so ask someone in one of those roles. Developers can use `/code-review` when they want a review on demand while working.